**My MCP tool only sends text back to Claude. Is there any way to show people something visual in the chat instead of a line of numbers?**

Yes. You can add an interactive UI to an MCP server, the program that gives Claude tools to call, so that a tool's result appears inside the Claude conversation. Take the `roll_dice` tool from Anthropic's "Build your first MCP server for Claude" quickstart. As first written, its handler returns text like this:

```text
Rolled 3d20: [16, 10, 20] total=46
```

Given a small UI, the same tool can show the dice within the conversation. The UI is an addition you make to the server after the basic tool works.